# Adding a file to a Managed Agents session

In the Claude API, a session resource is an item attached to a Managed Agents session. Add Session Resource, a beta endpoint, attaches one:

```
POST /v1/sessions/{session_id}/resources
```

The path has a single parameter, the string `session_id`, which identifies the session that receives the resource. The example requests for this beta endpoint carry `anthropic-beta: managed-agents-2026-04-01` together with `anthropic-version: 2026-10-21`.

Three parameters make up the JSON body, and two of them are required.

| Parameter | Required | Value |
|---|---|---|
| `file_id` | yes | string, 1 to 128 characters |
| `type` | yes | `"file"` |
| `mount_path` | no | string of 1 to 4096 characters, or null |

The `file_id` parameter refers to a file that was uploaded earlier. Adding a resource is therefore a second step: the upload has to happen first, and the ID of the uploaded file is what goes into the request. The `type` parameter states the kind of resource, and its value is `"file"`.

A mount path is the location in the container where the file is placed. A caller who wants a specific location sets `mount_path`. Otherwise the default applies, which is `/mnt/session/uploads/<file_id>`. The smallest complete body relies on that default:

```json
{
  "file_id": "file_011CNha8iCJcU1wXNR6q4V8w",
  "type": "file"
}
```

With this body, the file is mounted at `/mnt/session/uploads/file_011CNha8iCJcU1wXNR6q4V8w`.